Before uploading a skill to claude.ai, sending it to the Skills API, or packaging it with `package_skill.py` (from the anthropics/skills repository), check the keys in its `SKILL.md` frontmatter. All three routes permit the same short set: `allowed-tools`, `compatibility`, `description`, `license`, `metadata` and `name`. That set is the list of fields in the Agent Skills spec, and it is much smaller than what Claude Code itself accepts for its own skills.